A veterinary surgeon is going on leave, and the practice manager wants to set up shared access on her phone account, adjust it midway and remove it when she returns. The practice's developer, Mei, searches Zoom Phone's endpoints for those three steps.

All three use one Zoom Phone API path, `/phone/users/{userId}/settings/{settingType}`, which handles a user's shared access settings. The Phone reference in the Zoom plugin for Claude pairs each method with an operation ID:

```
POST   addUserSetting      add a user's shared access setting
PATCH  updateUserSetting   update a user's shared access setting
DELETE deleteUserSetting   delete a user's shared access setting
```

Mei has to watch one near-duplicate name. The singular `updateUserSetting` changes a shared access setting, while the plural `updateUserSettings` is a `PATCH` on `/phone/users/{userId}/settings`, without `{settingType}`, and updates the user's profile settings.